**Design note: an inventory agent that thinks across tool calls on the Claude API**

*Goal.* We want a small inventory agent that reasons between tool calls and carries its reasoning from one turn to the next. The Claude API supports this pattern by combining tool use with thinking, the feature in which Claude reasons before answering and returns that reasoning as content blocks.

*The loop.* Thinking operates inside the tool loop, and our application is responsible for returning the thinking blocks. Each assistant turn is appended to `messages` exactly as the API produced it. We do not edit, reorder or drop blocks from a run of thinking blocks, since doing so in any assistant turn returns a 400 `invalid_request_error` saying the blocks cannot be modified. Thinking with tool use also has rules for changes made during a turn, for tool choice, and for where thinking appears, and the loop has to be checked against them.

*Memory across turns.* Which earlier thinking blocks are kept is decided per model. The design therefore cannot assume that every Claude model retains the same reasoning from past turns, and a change of model means checking this behavior again.

*Context and cache.* Thinking counts against the context window, so we account for it when planning long inventory sessions. We monitor `usage.output_tokens_details.thinking_tokens` to see how much output went to reasoning. Prompt caching interacts with thinking too, and some changes invalidate the cache. Our `cache_control` breakpoints go on a block after the thinking, never on a thinking block itself, which the API rejects. The thinking that precedes the breakpoint is cached along with it.